Two workspace settings shape the geography of a Claude Managed Agents (beta) session that replaces its agent's model. If the replacement `model` object says nothing about geography, any pin on the agent is dropped and requests go by `default_inference_geo`. At creation, the overridden value is also checked against `allowed_inference_geos`. A developer who wants the session to keep a specific geography, even the one the agent already had, states it in the `agent_with_overrides` request by adding `inference_geo` to the `model` object.